**Claude asked to export Xcode's agent skills before checking my iPhone Duo layout. What is that, and does it affect only this project?**

*I assumed saying yes would be local to this repo.*

It isn't limited to one project. Xcode includes agent skills meant to guide coding agents, and one of them covers getting an app's layout ready for the iPhone Duo. Before a layout check on an iPhone Duo in the iOS Simulator pane (public beta in Claude Code Desktop on macOS), Claude may ask whether to export those skills to your personal skills folder. After they land in that folder, Claude Code loads them in your other projects as well, so consider that wider reach when you answer the prompt.